**Q: I passed `initial_events` to Claude Managed Agents, got no error, and the session just sits at `idle`. If it weren't supported, wouldn't the API have refused it?**

It wouldn't. When your organization's beta header doesn't carry `initial_events` yet, the field is dropped at the gateway, not rejected. Poll `sessions.retrieve` while the status is `idle`, then list the events. An idle session with no events means the field was dropped. If the seeded message is in the event log, keep waiting. In Python (`anthropic>=0.118.0`), with `session` returned by `sessions.create`:

```python
import time

BETAS = ["managed-agents-2026-04-01"]
deadline = time.monotonic() + 60
while session.status == "idle" and time.monotonic() < deadline:
    time.sleep(1)
    session = client.beta.sessions.retrieve(session.id, betas=BETAS)
if session.status == "idle":
    events = client.beta.sessions.events.list(session.id, limit=1, betas=BETAS)
    if next(iter(events), None) is None:
        raise RuntimeError("initial_events was dropped")
```